**Our Ruby worker calls Claude with a build tool that runs for minutes, and the other results of that turn are stuck behind it. What's the setup to fix this?**

Without async tools, Claude gets none of a turn's tool results until the slowest call returns. To switch the build to async in the Ruby SDK, put `status: "running"` on its `tool_result`, send that immediately, and send a second `tool_result` for the same call when the build ends.

The Messages API request also needs the wait tool in `tools`, written as a hash. Create the client with 10 retries so that a short API overload is less likely to end the loop mid-build:

```ruby
client = Anthropic::Client.new(max_retries: 10)
wait_tool = {type: "wait_20261101", name: "wait", max_wait_seconds: 600}
```

Claude calls `wait` when it has nothing else to do or say, and your worker answers that call.